Lucía, a recruiter's automation developer, has collected thirty job ads with hand-written summaries and is tempted to paste all of them into her Claude prompt on day one, just to be safe.

The recommended path with Claude is to start simple. She begins with one-shot prompting, a single sample input/output pair in `<sample_input>` and `<ideal_output>` tags, and adds more examples only as needed. Then she tests iteratively: she runs a prompt evaluation, which scores Claude's outputs on test cases, and lets the results decide which examples to add. If the scores dip on ads for part-time roles, she adds a pair covering one, turning the prompt into multi-shot prompting with several examples, and evaluates again.